The Activity Feed in Anthropic's Compliance API makes an activity queryable within 1 minute of its occurrence and retains it for 6 years. These two figures hold for both consumption patterns, window polling and cursor-driven incremental reads. One category can be slower than the 1-minute figure: Security posture activities may take longer to become queryable.